Custom sub-agents in the Claude Agent SDK handle parallel tasks for Bolt's design system agent while keeping the main agent's context clean. Dominic Elm, Founding Engineer at StackBlitz, which builds Bolt, named two benefits. "It helps with overall speed because you can parallelize things," he said. "Also, what the sub-agent does isn't polluting the main context window."